Version 1.0.51 of Claude Code, Anthropic's agentic coding tool for the terminal, made three adjustments to existing features. The `--append-system-prompt` flag became usable in interactive mode, where it had previously been limited to `--print`/`-p`. The `/doctor` command gained the ability to help identify and fix invalid setting files. The auto-compact warning threshold was increased from 60% to 80%.